**Q: I've sat through plenty of management presentations. Does dd-meeting-prep stop at historical financials, as I'd assume, and skip next year's plan?**

It covers both. The management presentation template in dd-meeting-prep, a skill in the private-equity plugin of Anthropic's anthropics/financial-services repository, has a Financial Deep-Dive group and a Forward Look group. Financial Deep-Dive asks management to walk through the margin bridge, meaning what has changed and why. It also raises one-time or non-recurring items, maintenance versus growth capex (capital expenditure) and working capital seasonality.

Forward Look turns to the budget or plan for next year. It asks which assumptions management is most and least confident in, and what would need to go right or wrong for the company to significantly beat or miss plan.